Suppose a customer's status sits at `pending` and a feature their approval covers never turns on. For a platform that offers Enterprise Frontier Safeguards (EFS) on Claude Platform, a known explanation is the timing of the mark: the platform marked this customer back when zero data retention (ZDR) terms were the only terms it had. Such a mark is what leaves the `storage` feature set to `inactive`. If the timing doesn't explain it, the question belongs with the Anthropic account team, or with Anthropic sales when no account team exists.